Open questions, in the policy-starter skill of Anthropic's ai-governance-legal plugin (claude-for-legal repository on GitHub), are the 2-3 items at the bottom of each section of a draft AI usage policy. They are decisions the attorney needs to make before that part of the policy is ready. The skill separates them from the inline `[review]` flags: open questions are the "we don't have a position here yet" items, and the inline flags are the "fill in the specifics" items.